`tone-matching.md` and the shared voice profile do different jobs in the invoice-chase skill of Anthropic's Small Business plugin. The file `tone-matching.md` uses a customer's payment history to decide how firm a payment reminder is. The voice profile decides how that reminder sounds. The skill describes these as two separate things at work and says that both matter.